**Q: My MCP server has one tool that modifies documents and another that reads them. What's a quick way to prove the edit really lands?**

Run them back to back in the MCP Inspector, which comes with the Python MCP SDK and starts with `mcp dev mcp_server.py`. It lets you test several tools in sequence to verify a workflow.

In the Tools tab, select your edit tool, for example `edit_document`, fill in its inputs and run it. Then immediately select the read tool, such as `read_doc_contents`, enter the ID of the same document, and run that. The inspector keeps server state between calls and displays the returned data, so you can see whether the change was applied correctly.